**Changing the system prompt from the Claude Code command line**

Overriding the system prompt in print mode (the mode started with `--print` or `-p`) gained a file-based option on July 23, 2025, when Claude Code 1.0.55 added `--system-prompt-file`. Appending to the system prompt had already spread beyond print mode: as of version 1.0.51 on July 11, 2025, interactive sessions could do it as well, using the flag `--append-system-prompt`.